Messages fail with a 400, answers to calls might fail the same way, yet interrupting the agent still works. In a Claude Managed Agents session with async tools (beta, header `managed-agents-2026-04-01`), this pattern fits a workspace that doesn't permit the session's inference geography. The rejection of `user.message` events for this cause is resolved by allowing that inference geography in the workspace again.